**What is Bota on the Claude marketplace? Is it some kind of note-taking tool?**

Bota is a plugin on the Claude marketplace that works with audio you have already captured. It connects Claude to the recordings from your Bota device, which cover meetings, calls and conversations that happen away from your desk. Once you add it to Claude, you can search those recordings, read their transcripts and play them back inside Claude. The listing sums it up in one line: "Search, read and play back your Bota recordings and transcripts in Claude". The material it draws on is your own Bota recording history.